**How to estimate the cost of a full eval run for a Claude app**

Start with a pilot: run the eval on M of your N cases and keep the result rows, each with its `usage` data. That data is the sole basis for the estimate. Surveys of historical logs and medians taken from the dataset routinely miss by 2-4×, because they do not capture the mode flags, cache state, number of agentic turns or retries that the eval really executes.

1. **Count tokens per case.** Add input and output tokens from each pilot row. When a model grades the outputs, add the judge's input and output as well. Report `min / median / max` per case, since a mean alone hides the spread.
2. **Find the right prices.** Anthropic's first-party per-token prices may not match what you pay on Bedrock, Vertex or another provider. For those, use the provider's rate card.
3. **Price every `usage` field.** Base input and output tokens go at the model's listed rate. Cache writes cost 1.25× the input price. Cache reads have their own rate, which differs by model.
4. **Scale up.** A rep is one repetition of a case. With C as the measured cost per case, the total is:

```
full run = N cases × R reps × $C   (range $Ylo-$Yhi)
```

Write the formula out when you present the number, together with the low and high ends, so that anyone approving the spend can inspect the assumptions. The approved N and R are the ones you run; a change to either calls for a new estimate and a new approval. Once the full run has finished, overwrite the projected figure with the measured one wherever it was recorded.